The international-expansion skill, a planning framework for international hiring in the employment-legal plugin of Anthropic's claude-for-legal repository, states that it is not a substitute for engaging outside counsel. Its wording leaves no room for skipping that step: "every new country requires local counsel, no exceptions." The statement is the final entry in the skill's list of things it does not do.